**Q: I was going to host my dashboard as a normal website and have the assistant paste a link. Honestly, what would users lose compared with an MCP App?**

Mostly they would lose their context. An MCP App is an interactive HTML interface that a Model Context Protocol (MCP) server returns and that the host, for example Claude Desktop, renders in the chat. Because it lives inside the conversation, the dashboard sits right beside the discussion that led to it. Users don't have to switch tabs, they don't lose their place, and they aren't left wondering which chat thread had that dashboard. A standalone page reached by a link is separate from the conversation and can't match that.